`skills/_staged/` is the directory where a project built on `anthropics/commerce-agents` parks flows that are outside its v1 index, the set of flows enabled for the first version. Parking works because `load_skills`, defined in `commerce-common/commerce_common/skills.py`, reads only the direct children of the skills directory, so anything nested under `_staged/` is not loaded. The commerce-builder plugin's `/add-commerce-flow` command moves a parked flow back up.